# How to block all desktop extensions in Claude Desktop, and how to undo it

Desktop extensions are local MCP servers that members install in Claude Desktop. Enterprise plans offer a control named **Block all desktop extensions**, which turns them off for your members, even the ones on your allowlist (the list of extensions members may install). The control is in beta and requires Claude Desktop 4.29.0 or later. An Owner can set it, and so can a member whose custom role has **Owner access**.

## Block extensions

1. Open **Organization settings > Connectors**.
2. Turn on the **Limit the desktop extensions that your team can install on their desktop.** toggle, which enables the allowlist.
3. Select **Block all desktop extensions**.
4. In the **Block all desktop extensions?** dialog, select **Block all**.

The next time Claude Desktop receives the setting, installed extensions stop working and the extension directory disappears from view.

## Know who is covered

The block is tied to accounts in your organization. A person who signs in with a personal account on the same computer is not blocked. Covering every account on a computer takes a device key, a setting that your device management tool installs on the machine.

## Allow extensions again

Both ways back are in **Organization settings > Connectors**:

- To permit only your allowlisted extensions, select **Allow only the extensions on the list**.
- To permit any extension, turn off the **Limit the desktop extensions that your team can install on their desktop.** toggle, and then select **Allow any extension** in the **Allow any desktop extension?** dialog.